Surveyors open a session in a drone-mapping assistant by attaching aerial photos, a site-plan PDF and a file of elevation readings, and Claude fetches a web page about local soil types. Once the app condenses the first hour of chat, Claude can no longer point to features in the photos.

The app uses on-demand compaction, a beta feature of the Messages API (header `compact-2026-09-04`) in which a request with the `compaction` parameter returns a `compaction` block holding a text summary. That block replaces the messages it summarizes, and four kinds of content in those messages do not survive the swap: images, documents, `container_upload` blocks and fetched URLs.

Before the next question about the photos, the app should attach them again. The elevation file must be re-uploaded, and facts from the PDF or the web page must be restated or supplied again if a later turn needs them.